**Opening Claude Desktop from a website, script, or another app**

A developer who wants a web page, a script, or a separate application to open Claude Desktop and take the user directly to a chat, a Cowork session, or a Code session can do it with a link. The desktop app on macOS, Windows, and Linux answers to its own URL scheme in much the same way that browsers answer to `https://` addresses. That scheme is `claude://`, and URLs built on it are Claude Desktop's deep links. This one, for instance, starts a new chat:

```
claude://claude.ai/new
```